Link rot is the problem a digital-archive startup sells a fix for: customers upload old bibliographies, and an agent checks whether each cited address still works. The addresses differ with every upload, so no host list can be prepared beforehand.

This is the one case Claude Managed Agents (beta) reserves `unrestricted` networking for: sites that cannot be listed in advance. In the Python SDK:

```python
environment = client.beta.environments.create(
    name="link-checker",
    config={
        "type": "cloud",
        "networking": {"type": "unrestricted"},
    },
)
```

Because sandbox code can then reach any host outside a general safety blocklist, precautions come with it. Secrets and sensitive files stay out of the sandbox, and the agent receives only the credentials this task needs. The developer should also consider moving the `bash` tool's permission policy from the default `always_allow` to `always_ask` or `auto`, and watching the session's events.